**Experienced dev here. I have a hardcoded table of Claude context windows and output limits in our repo. Is there anything more current that I can check it against?**

Query the Claude Models API. It returns live capability data for each model: the context window, the maximum output tokens, and support for features such as thinking, vision, effort and structured outputs. A table like yours is a cached copy, so whenever the current value matters, the Models API is the better place to get it. This Python SDK snippet reads two limits for Claude Opus 4.8, with `client` as your API client:

```python
m = client.models.retrieve("claude-opus-4-8")
m.max_input_tokens   # context window
m.max_tokens         # max output tokens
```